**MLX fails and PyTorch is crawling in Claude Science on my Apple silicon Mac. Is something broken?**

Probably not. Claude Science runs code in a sandbox, a restricted environment that limits what code can reach, and by default that sandbox has no access to an Apple silicon Mac's GPU. The restriction helps protect the Mac. Without the GPU, PyTorch falls back to the CPU and MLX doesn't work.

You can turn the GPU on, but the trade-off is serious: code can then get out of the sandbox and do anything you can do on that Mac. There's also one hard block. If your admin requires a sandbox for Claude Code, the GPU can't be turned on.